`GET /` and `POST /` are the readiness routes of the Claude Tag gateway sample (anthropics/claude-tag-wif-gateway-sample). They run the same token validation and principal mapping as every other route in the gateway. A mapped agent receives this body:

```json
{"ok": true}
```

A valid token with no mapping gets 403, and any other token failure gets 401. When the token issuer's key set cannot be fetched, the response is 503.